**`get_completion(prompt)`**

`get_completion` is the Python helper that sends prompts to Claude in the Claude Cookbook's Pinecone retrieval-augmented generation recipe, published February 18, 2024 and written for the older claude-2.1 model. It relies on a client built with `anthropic.Anthropic(api_key=ANTHROPIC_API_KEY)`. The helper calls `client.completions.create` with the model `claude-2.1`, the prompt string and `max_tokens_to_sample=1024`, and it returns `completion.completion`.

```python
import anthropic

client = anthropic.Anthropic(api_key=ANTHROPIC_API_KEY)

def get_completion(prompt):
    completion = client.completions.create(
        model="claude-2.1",
        prompt=prompt,
        max_tokens_to_sample=1024,
    )
    return completion.completion
```